The decider of a request for a directory connector is recorded as either a person or a key. A member of the organization is shown only by user ID, name and email address, while an Admin API key is shown by its ID. In List Connector Request Requesters results, this information is in each entry's `resolved_by` field, which is null whenever a Connector Request's field of that name would be. The Claude API offers this endpoint through the Connectors API, in beta for Claude Enterprise organizations that have not enabled HIPAA readiness.